**New to this: why would a Binder Gauntlet report bother counting tryptophans and tyrosines in my design?**

The count tells the lab whether it can measure protein concentration by A280, that is, absorbance at 280 nm. The developability reference in the Binder Gauntlet skill (anthropics/life-sciences) states that a protein with zero tryptophan (W) and zero tyrosine (Y) cannot be quantified by A280, and that this is common for small helical designs. Claude therefore counts W and Y in each sequence and, when both counts are zero, flags the design for the lab. A280 is among the sequence-only items that the skill's `scripts/sequence_profile.py` outputs in one table.